# Worked example: one study session with Claude in Claude Academy

Priya holds an eligible seat on her company's Team plan. An owner has turned on Claude in Academy, the organization setting that permits Claude use in Claude Academy, and Priya signs in with her account in that organization.

Partway through a lesson she meets an idea that she doesn't follow. Working on a Windows laptop, she presses Ctrl+K, types her question, and hits Enter. On a Mac the shortcut would be ⌘K, and clicking "Ask Claude" works as well. Ask Claude bases its answer on Academy lessons and includes links to courses, tutorials, and use cases. The page she is reading and her course progress are both things Claude may consider in its response.

Further down is a dense paragraph describing a process. Priya selects it, and a toolbar appears offering "Visualize," "Quiz me," and "Ask Claude." She clicks "Visualize," which turns the passage into a diagram. After studying the result, she highlights the same text again and picks "Quiz me" to test herself on it.

Later she uses a Knowledge check, in which she chats with Claude and gets feedback on how well she understands the material.

At the end of the session her question changes from "what does this mean?" to "what should I study now?" That need belongs to Chat with Claude, the feature that offers suggestions for what to learn next.

| Priya's need | Feature |
|---|---|
| An explanation | Ask Claude |
| A diagram of a passage | Visualize |
| A test on a passage | Quiz me |
| Feedback on understanding | Knowledge checks |
| A next step | Chat with Claude |